An interface with one panel for Claude's reasoning summary and another for the reply needs to sort incoming pieces of a Claude API stream. Every piece comes in a `content_block_delta` event, whichever panel it belongs to, and the two kinds store their text under different attributes. This Anthropic Python SDK loop, for a request with `display` set to `"summarized"`, collects them separately:

```python
summary, answer = [], []
for event in stream:
    if event.type == "content_block_delta":
        match event.delta.type:
            case "thinking_delta":
                summary.append(event.delta.thinking)
            case "text_delta":
                answer.append(event.delta.text)
```

The deciding field is `event.delta.type`: `thinking_delta` marks summary text and `text_delta` marks answer text.